**Worked example: from a test case id to a narrated Kobiton run**

A tester has added the Testing plugin from the Claude marketplace, which works with the Kobiton mobile testing platform. She knows the id of one test case and wants to see it run. This example follows one command and two skills from the plugin, as its listing describes them.

*Credentials.* She starts with the setup command:

```
/setup
```

It fetches Kobiton credentials from the authenticated MCP server and writes them to a file in her home directory, `~/.kobiton/.credentials`.

*Creating the run.* She then asks for a run and supplies nothing except the test case id. This request matches the create-test-run skill, which builds a Kobiton test run from either a test case or a suite. Her request is incomplete, and the skill covers that situation: when a user provides only partial details, or just a test case id, its instructions say to fill in the remainder with sensible defaults. After creating the run, the skill offers to monitor it.

*Watching the run.* She accepts the offer. Monitoring is the purpose of the monitor-test-run skill, which watches a Kobiton test run that is in progress and narrates it to the user. At the outset, the skill reads her organization's live-remediation flag. It then polls the run, checking repeatedly, and keeps doing so until every execution is terminal, meaning that each has reached a final state. Surfacing the live-remediation URL to her is also part of the skill's job.